**Tracing why a Claude Enterprise member can't use a connector tool**

When a member reports a restricted tool, the wording on their screen won't reveal who imposed the limit. It reads the same for an organization-level restriction, a role-level restriction, or the two together. The way to diagnose it is to check the tool in two places and set the values side by side: the grants in that member's custom roles, and the organization-wide tool policy for the connector in Claude Enterprise organization settings.